Whether an application calls a supported Claude model through the Messages API or runs it in Managed Agents, a safety check can decline a request, and that behavior is always on in both. The feature is called classifier refusals. On the Claude API, Managed Agents carries it with beta status, while the Messages API has it as available.